# How to turn on Claude Science for a Team or Enterprise organization

Claude Science, the beta set of scientific research tools for Claude, is rolling out on five plans: Pro, Max, Ultra, Team, and Enterprise. Two of those plans, Team and Enterprise, need an administrative step before members can use it. This guide walks through that step.

**Who can do it.** The person who enables the feature must hold the role of Owner or Primary Owner in the organization. A member without one of those two roles should ask someone who has one.

**Steps for the Owner or Primary Owner**

1. Open Organization settings in Claude and go to the Claude Science page. The direct address is claude.ai/admin-settings/claude-science.
2. Turn Claude Science on.
3. Give members the address where the feature is used, claude.ai/science. Access is moving there, into Claude, from the standalone Claude Science desktop app.
4. Find out whether any members worked in the standalone desktop app earlier. Those people can bring their work over, and the Claude Science migration FAQs explain how.

**Two addresses that are easy to confuse**

| Address | Purpose |
|---|---|
| claude.ai/admin-settings/claude-science | An Owner or Primary Owner on Team or Enterprise switches the feature on |
| claude.ai/science | People use Claude Science |

The requirement for an Owner or Primary Owner to act first is specific to Team and Enterprise, and the feature remains a beta that is still rolling out.